After a week of test calls, a QA engineer wants her tool to clear the junk entries from Zoom Phone call records. She cannot tell whether clearing her own entries and clearing her teammates' entries involve different APIs.

They involve the same two APIs under different permissions. The classic OAuth scopes reference in the Zoom plugin's oauth skill (`partner-built/zoom-plugin` in `anthropics/knowledge-work-plugins`) associates both `phone_call_log:write` and `phone_call_log:write:admin` with Delete a user's call log and Delete a user's call history. What separates them is whose data they reach. The `phone_call_log:write` scope is described as "View and manage your call log information," and `phone_call_log:write:admin` as "View and manage all users' call log information." The first scope fits her own test entries, and the admin scope fits a cleanup across the team.